# Briefing: Zoom RTMS for Video SDK sessions

**Subject.** Zoom Realtime Media Streams (RTMS) can deliver live media from Zoom Video SDK sessions as well as from meetings and webinars. This briefing summarizes what the `zoom-rtms` reference skill, in the partner-built Zoom plugin of the anthropics/knowledge-work-plugins GitHub repository, says about the Video SDK case.

**App type and credentials.** A Video SDK App is required. It authenticates with an SDK Key and SDK Secret, and the skill states that these are not the OAuth Client ID and Secret.

**Trigger and payload.** Streaming is announced by the webhook event `session.rtms_started`. Its payload identifies the session with `session_id`, so a handler written for meetings that looks for `meeting_uuid` needs to read `session_id` instead. The skill's Webhooks reference has the payload details.

**What carries over.** Once connected, the protocol is identical to the one for meetings. That protocol is a two-phase WebSocket design with one connection for Signaling and another for Media, and the skill describes the lifecycle as Webhook -> Signaling -> Media -> Streaming. The Video SDK differences listed above concern the app, its credentials and the webhook.

**Reading order for someone new to RTMS.** The skill's general path for newcomers has six steps. It opens with the preflight checks in `RUNBOOK.md`, moves to understanding the architecture, and then asks for a choice between the SDK and a manual WebSocket implementation. The remaining steps are to understand the lifecycle, configure the media types, and finally troubleshoot any issues.